**Finding out whether one request to Claude is enough**

To learn whether a simple Claude feature needs to become a bigger build, a developer feeds it real inputs and grades the outputs. For support replies produced by a single Messages API request, last month's real tickets serve as the inputs, and the team's written description of a good reply serves as the grading standard. The developer then reads the misses and notes the ticket kinds behind them. This sort of test is called an eval.